Claude's memory tool extends beyond the first-party Claude API to six more platforms. They are Amazon Bedrock, Amazon Bedrock (bedrock-runtime), Claude Platform on AWS, Claude Models on Google Cloud (Anthropic managed), Claude Models on Google Cloud (Google managed) and Microsoft Foundry. On each one, the tool, which keeps information in files across conversations, is available through the Messages API for all models.